An analyst moving from a venture firm to a charitable foundation notices that the information on promising people rarely arrives in tidy tables, and he asks whether language models suit that kind of material. Soomin Syd Kim, project director at Brian Impact Foundation, thinks they do. In Anthropic's case study she said: "Most of the data we use in the philanthropy sector is unstructured, so it is perfect for GenAI and large language models." She also noted that investors performing due diligence face a similar problem, so the analyst would recognize it from his old job. Her team applied this view in BEES, its platform that uses Claude to summarize data about potential fellows.